To see whether edits to `CLAUDE.md` raised or lowered its Claude token count relative to git HEAD, load both versions in Python: `subprocess.check_output` fetches the committed text and `open().read()` gets the working copy. Since the Claude API counts statelessly, each version needs its own call to `messages.count_tokens` in the Anthropic Python SDK, and `count(after) - count(before)` is the change for `claude-opus-5-6`.

```python
import subprocess
from anthropic import Anthropic

before = subprocess.check_output(["git", "show", "HEAD:CLAUDE.md"], text=True)
after = open("CLAUDE.md").read()

client = Anthropic()
def count(text: str) -> int:
    return client.messages.count_tokens(
        model="claude-opus-5-6",
        messages=[{"role": "user", "content": text}],
    ).input_tokens

print(count(after) - count(before))
```